**I'm new to certificates. Before my Claude Enterprise MCP tunnel serves the certificate from the CA that setup added, is there something I should confirm?**

Yes. Confirm that the certificate authority (CA) stored by the install is the one that signed the stored server certificate. You do this with `openssl verify` from OpenSSL 3. On Docker Compose, run it in the deployment directory on the first host:

```bash
sudo openssl verify -no-CApath -no-CAstore -CAfile data/ca.crt data/tls.crt
```

On Helm, the same check uses `ca.crt` and `tls.crt` from the `mcp-tunnel` Secret. Go on with the switch only when the output says `OK`. With any other result, don't continue and don't revoke anything. If yours is a research preview tunnel, the procedure holds only from release 3.0.0 onward.